# Troubleshooting: Mixed-Up Claude Model IDs on Amazon Bedrock and Claude Platform on AWS

**Situation.** A configuration written for Amazon Bedrock was copied into a project on Claude Platform on AWS, or the reverse, and the model ID belongs to the other platform.

**Cause.** These are two separate offerings with different naming. Claude Platform on AWS takes Claude API model IDs, using the dateless form where the Claude API has an alias, and does not use Bedrock-style IDs. Amazon Bedrock has IDs of its own.

**Fix.** Use the column for your platform.

| Model | Claude Platform on AWS | Amazon Bedrock |
| :-- | :-- | :-- |
| Claude Fable 5.2 | `claude-fable-5-2` | `global.anthropic.claude-fable-5-2` |
| Claude Opus 5.6 | `claude-opus-5-6` | `global.anthropic.claude-opus-5-6` |
| Claude Sonnet 5.6 | `claude-sonnet-5-6` | `global.anthropic.claude-sonnet-5-6` |
| Claude Haiku 5.5 | `claude-haiku-5-5` | `anthropic.claude-haiku-5-5` |

The Bedrock ID for Claude Haiku 5.5 has no `global.` prefix. Each Bedrock value is the ID on the bedrock-mantle endpoint, except that a model Bedrock serves only on its bedrock-runtime endpoint is shown with its inference profile ID.

The short IDs in the Claude Platform on AWS column are the Claude API IDs. Microsoft Foundry and both variants of Claude Models on Google Cloud (Google managed and Anthropic managed) share them.

**Related differences.** For Claude Sonnet 4.5 and later, Bedrock provides global endpoints, which route dynamically, and regional endpoints, which guarantee data routing. Claude Models on Google Cloud (Google managed) has three endpoint kinds: global, multi-region and regional. Claude Platform on AWS follows Anthropic's first-party model lifecycle, while Bedrock sets its own lifecycle dates.